**How does the Zoom plugin's whiteboard example keep everybody's drawing in sync? Does it ship the whole canvas around as an image?**

It sends individual strokes. The collaborative whiteboard sample in the Zoom plugin's In-Meeting Apps guide, in Anthropic's knowledge-work-plugins repository, draws on an HTML canvas. Each mouse movement while drawing becomes a stroke object with from and to coordinates, a color and a width. The stroke is drawn locally and then broadcast to others:

```javascript
const stroke = {
  from: { x: lastX, y: lastY },
  to: { x: e.offsetX, y: e.offsetY },
  color: currentColor,
  width: currentWidth
};

drawStroke(stroke);
broadcastStroke(stroke);
```

Strokes arriving from remote participants go through the same `drawStroke` function:

```javascript
onRemoteStroke((stroke) => {
  drawStroke(stroke);
});
```